An OS 27 beta is required for any iOS or macOS app that authenticates to the Claude API through App Attest, and the Swift APIs involved might change during the beta period. Both limits come from the library that apps rely on for App Attest. That library is the Claude for Foundation Models Swift package, a beta release found on GitHub at github.com/anthropics/ClaudeForFoundationModels.